A group opted in to the Claude Code iMessage plugin with the default `requireMention: true` and no pattern configured will never produce a matching message. Highlighting someone as `@Name` does not count on its own, since iMessage lacks structured @mentions and `chat.db`, the Messages database, stores no mention marker for that styling. The fix is to define at least one regex before adding the group, for example with `/imessage:access set mentionPatterns '["^claude\\b", "@assistant"]'`. A match against `mentionPatterns` is the sole trigger in that mode.